**Claude Duet: questions and answers on access and setup**

*Is there a waitlist?*
No. Anthropic announced on December 10, 2026 that Claude Duet, its proactive agent for work, had left research preview and was available without one.

*Which plans and devices were covered?*
The app was open to Pro, Max, Ultra, and Team subscribers. It ran on iOS, Android, Mac, and the web.

*Was it available everywhere?*
It was available in more than 150 countries, but not in the EEA, the UK, or Switzerland. Anthropic said it was working to add support in those places.

*What about Enterprise plans?*
They could request access to a private beta, either by reaching out to their account team or by filling out the contact sales form.

*Why did Anthropic build it?*
The company pointed to how much of the workday is spent tracking what is happening, updating documents, and communicating across apps. Senior executives often have staff for that work, it said, but most people do it themselves.

*Which model does it use?*
By default it runs on Claude Opus 5.5. In December 2026 Anthropic called that model its strongest daily driver for knowledge work and computer use, and said it holds context well over long, complex projects.

*How does it connect to business tools?*
The Claude Marketplace offered over 15,000 connectors and plugins. When a site has no connector, Claude Duet can turn to its own remote browser.

*Can it work with a user's computer or files?*
Users can opt into computer use on the Mac. They can also grant read-only access to files that they pick.